**Q: After upgrading to Java SDK 3.22.0, names involving gitlab, cli and sha don't resolve the way they did. Were those features dropped?**

They were renamed, not dropped. In Anthropic Java SDK 3.22.0 (2026-12-14), the names for the `gitlab` plugin marketplace source and the `cli` component type changed to follow each language's spelling of GitLab and CLI.

Names containing the word sha changed in the same manner, to follow each language's spelling of SHA. That covers `commit_sha` and `last_sync_read_sha` on plugin marketplaces, and `sha` on the beta Managed Agents commit checkout. Note that last one: code using the beta Managed Agents commit checkout can be affected even if it never touches plugins.